**Checking whether an organization can get usage reporting**

Before promising leadership an overview of how teams use Claude, Devon, an IT administrator at an engineering firm, wants to confirm that his company's setup qualifies.

The feature he has in mind is smart reports, which show how an organization uses Claude. They are available on Claude Enterprise plans, but the plan alone doesn't settle it. Smart reports aren't available for organizations that use any of these:

- customer-managed encryption keys (CMEK)
- a HIPAA configuration
- a hybrid deployment

One more exception concerns Claude Code: smart reports are unavailable for Claude Code for Claude Enterprise organizations that use zero data retention.

Devon should therefore confirm that the firm is on Claude Enterprise, compare its configuration against those three exclusions, and check for zero data retention if he wants smart reports for Claude Code.